**I'm a clinician who has barely written a line of code. I heard Anthropic's healthcare webinar features doctors building apps without much programming experience. Is that true, and what tools are they using?**

Yes, that's accurate. Anthropic's on-demand webinar "Claude Code for Healthcare: How Physicians Build with AI" presents healthcare professionals who build clinical applications without extensive coding backgrounds. The two it names are Dr. Graham Walker, an emergency medicine physician, and Dr. Michał Nedoszytko, a cardiologist. The tools involved are Claude Code and Claude Cowork, which the webinar page calls "the latest." Anthropic says viewers will come away with insights and concrete examples of how to get started building.